**Question:** How do I read this error? It came back as a 403 when I listed chats through the Compliance API.

```json
{
  "error": {
    "type": "permission_error",
    "message": "Missing required scopes. Got: ['api:admin', 'read:compliance_activities'] Needed one of: ['read:compliance_user_data', 'read:org_audit']"
  }
}
```

**Answer:** This is the response that a Console Admin API key gets when it lists chats. The `Got` list shows the scopes your key holds, `api:admin` and `read:compliance_activities`. The `Needed one of` list shows what the endpoint accepts, and your key has neither entry. The fix is a different key type: a Compliance Access Key with `read:compliance_user_data`, created in claude.ai by the primary owner or an organization owner. A standalone Claude Console organization, one with no parent organization, can't create that key.